Vambe's Claude-powered agents serve several industries, according to the Claude Platform case study. Car dealerships use them within WhatsApp to qualify leads and guide customers through vehicle selection, financing options and test-drive scheduling. Healthcare clinics use them for appointment scheduling, reminders and patient follow-ups, and some have cut no-shows by up to 60%. In e-commerce and retail they support personalized product recommendations and real-time order assistance. Educational institutions rely on them to guide prospective students through program discovery, enrollment and financial aid queries.